**Troubleshooting: Go code for toolset overrides no longer fits the SDK**

**What you see.** A Go service that creates Claude Managed Agents was written when one config type served every built-in tool. After a move to an SDK with per-tool types, the code that fills the `configs` list of `agent_toolset_20260401` (the per-tool overrides) no longer matches. A teammate's TypeScript script, which sends the same settings, needed no edits.

**Cause.** In Go, as in Java, C# and PHP, `configs` is a union, and every entry has to be constructed from the type belonging to its tool. Python, TypeScript and Ruby pass plain dicts or hashes, and those holding only `name`, `enabled` and `permission_policy` carry on unchanged. That difference accounts for the untouched script.

**Fix.** Wrap the tool's params in `BetaManagedAgentsAgentToolConfigParamsUnion` and fill the arm for that tool. For `web_fetch`, with the settings elided:

```go
BetaManagedAgentsAgentToolConfigParamsUnion{OfWebFetch: &anthropic.BetaManagedAgentsWebFetchToolConfigParams{...}}
```

| Tool | Go arm |
|---|---|
| `bash` | `OfBash` |
| `read` | `OfRead` |
| `write` | `OfWrite` |
| `edit` | `OfEdit` |
| `glob` | `OfGlob` |
| `grep` | `OfGrep` |
| `web_fetch` | `OfWebFetch` |
| `web_search` | `OfWebSearch` |

**A related surprise.** If you compare responses with hand-written request JSON while checking the fix, each returned override will show a `type` even where the JSON had none. That is expected: `type` mirrors `name`, the server infers it when a request omits it, and responses never leave it out.